The `environment_variable` vault credential type in Claude Managed Agents (beta), which shows the sandbox a placeholder and substitutes the real secret at egress, is not yet supported in self-hosted sandboxes. In a `self_hosted` environment, register a custom tool for the authenticated call. A custom tool is one that your own application runs, so your application holds the credential and returns only the result to the agent.